**Q: If I update the claude-for-legal law-student plugin, my profile should still be there afterward, correct? Where is it kept?**

Correct. Anthropic's law-student plugin stores your practice profile in a file that survives plugin updates:

```
~/.claude/plugins/config/claude-for-legal/law-student/CLAUDE.md
```

The practice profile, also called the study profile, is what the plugin knows about you as a student, including the weak subjects that bar prep targets. Everything else the plugin saves lives in your working directory instead. That includes flashcard decks, IRAC session feedback, writing feedback and exam forecasts.